`create_sdk_mcp_server()` is an Agent SDK function in Python that groups functions decorated with `@tool` into a server. It is called with three keyword arguments: `name`, `version`, and `tools`, the list of tool functions the server contains. In Anthropic's agent-sdk-workshop, each tool category gets one such call. A notifications server holding a single tool looks like this:

```python
notifications_server = create_sdk_mcp_server(
    name="notifications", version="1.0.0",
    tools=[send_slack_message],
)
```